An overnight agent values vintage comic books for a collector's shop and saves one price estimate per issue. Its developer reads that the raw lookup material can be left out of responses, and wants to add that option to the existing tool entry, which says `web_search_20260209`.

The version has to change as well. In Claude's Messages API, the web search parameter `response_inclusion` requires `web_search_20260318` or later; neither `web_search_20250305` nor `web_search_20260209` accepts it. The working `tools` array is:

```json
{
  "tools": [
    {
      "type": "web_search_20260318",
      "name": "web_search",
      "response_inclusion": "excluded"
    }
  ]
}
```

This suits agentic workflows with no use for raw search content. It drops search blocks that a completed code execution call in the same response consumed, leaves token usage unchanged, and still returns direct-call results and paused-call results in full. Leaving the parameter out gives the default, `"full"`.